**Empty limits array after an update**

*I cleared the last custom limit on a group through Claude's Rate Limits API and the response came back with `limits` empty. Did something break?*

That's the expected result. A workspace rate limit update returns the group's entry, in the same shape as one item of the workspace list endpoint's `data`, with `type` set to `workspace_rate_limit`. Its `limits` shows only the overrides the workspace still holds on that group after your change.

A limiter type you cleared is left out, and when no override remains, the array is empty. The workspace then inherits the organization's values for the group. To view those inherited numbers, call `/v1/organizations/workspaces/{workspace_id}/rate_limits` with `include_inherited=true`, since the update response doesn't list them.